**Managed Agents additions in the Anthropic Go SDK, 1.79.0 to 2.5.0**

Claude Managed Agents support in the Anthropic Go SDK grew over four releases:

- 1.79.0 (2026-10-07) added `url_sources` to the `web_fetch` tool config.
- 1.80.0 (2026-10-09) added workflows, multiagent configuration and thread status filtering.
- 1.81.0 (2026-10-14) added `execution_identity` to agents.
- 2.5.0 (2026-11-02) added the session error types `tool_use_limit_reached_error` and `compaction_limit_reached_error`.